The Infor plugin on the Claude marketplace lists its tools by name, and every listed name begins with the prefix `M3_`. Examples from the list include:

```
M3_APS370MI_LstRecByPO
M3_APS450MI_CheckLineTol
M3_ARS200MI_SearchInvoices
M3_CMS055MI_LstByCustomer
M3_CMS975MI_Search
M3_CPS100MI_SelTotalLoad
```

The plugin connects Claude to Infor CloudSuites, with Infor M3 as the starting application.